**Q: Getting `eligibility_list_not_found` from the Claude API. Meaning?**

It means that no version of an eligibility list that your organization can read has the ID you sent. The Download Eligibility List endpoint, `GET /v1/user_profiles/eligibility_lists/{eligibility_list_id}/content`, returns it with HTTP status 404, as the value of `error.details.error_code` in the response body.

Check the `eligibility_list_id` in your path. It should be the ID of a version, in the form `elst_...`. This code is different from the other 404, `eligibility_list_file_retired`, which says that the version's file has been retired. The endpoint is in beta, requires `platform-efs-attestation-2026-11-05` in `anthropic-beta`, and can be called only by platforms that Anthropic has approved for it.